**When a long input violates a matching pattern in a Claude Code plugin eval mock**

A call to a mocked MCP tool can be rejected during `claude plugin eval` even though its value looks like a match, simply because the value is too long. Anchoring the pattern with `^` at the start increases the length it can check, while quantifiers such as `*` or `+` may reduce it, so keeping them to a minimum helps. The cause is the per-pattern length cap that Claude Code (v2.1.269 or later) applies to each `/regex/` in a mock's `expect:` key.

```yaml
expect:
  message: "/^Release/"
```